**Should our SLA timer reset when a reminder notice comes in for a Safety Case?**

Leave the timer alone. In Enterprise Frontier Safeguards (beta), you have 7 calendar days to respond to a Safety Case, counted from the `created_at` time in the Safety Case file. A Safety Notice, which is a message from Anthropic about your Safety Cases or your organization, has a `respond_by` field that says when Anthropic asks for an answer. That value doesn't extend the 7 calendar days.

For example, a Safety Case with `created_at` of `2026-11-23T18:42:07Z` has a window that ends 7 calendar days later, whatever notices arrive in between. Make your code tolerate a missing date too, because `respond_by` can be `null`.